# Checking a client's retry in MCP Multi Round-Trip Requests

Version 2026-07-28 of the Model Context Protocol (MCP) specification introduced Multi Round-Trip Requests (MRTR), the pattern by which a server obtains extra input while it handles `tools/call`, `prompts/get` or `resources/read`. The server answers the first request with an `InputRequiredResult`, which may carry `InputRequests`, a map from server-assigned keys to requests such as `elicitation/create`. The client gathers the answers and retries, sending them as an `InputResponses` object.

A server should not take that object on faith. It SHOULD confirm two things before using the data: that it is a valid `InputResponses` object, and that the information inside it can be parsed correctly.

When the check uncovers a protocol error, the reply SHOULD be a JSON-RPC error response with an appropriate error code and message. Malformed JSON, an invalid schema and internal server errors all belong to this category.

Two other imperfections are handled differently. The first is surplus. A client may put additional parameters into `InputResponses` that the server never expected, and the server SHOULD ignore whatever it does not recognize or need. A server that asked for a GitHub username and also received an unfamiliar field can simply continue with the username.

The second is absence. MRTR keeps a protocol failure apart from an incomplete answer: the former SHOULD produce a JSON-RPC error, whereas required input that the client left out SHOULD produce another `InputRequiredResult`. These rules are all at SHOULD strength, so they describe the recommended behavior of a server and are not stated as MUST requirements.